**Finding out why restarts keep failing**

Every time Farid changes the display mode in Claude Code with `/tui`, the program exits with `Claude Code couldn't restart`. He wants to file a useful bug report, but the message doesn't show the operating system's error.

A debug log captures it. Farid starts Claude Code from his shell with the `--debug-file` flag:

```bash
claude --debug-file claude-debug.log
```

He then repeats the switch in that session. If a restart from that session fails, `claude-debug.log` records a `Failed to relaunch:` line with the operating system's error. The file is in the directory he started Claude Code from.

The failing restart has to come from the session started with the flag. Farid copies the `Failed to relaunch:` line and includes it when he reports the problem.